The copy-a-listing skill in the Claude marketplace plugin Create Listing for Etsy makes a new Etsy listing from one the seller already has. The new listing is for a similar product and reuses the original's facts, photos, options and personalization, with new text. It is used when a seller wants to duplicate or clone a listing.